`ToolListChangedNotification`, the Model Context Protocol (MCP) 2026-07-28 message that reports a change in a server's tool list, has three fields. `jsonrpc` is always `"2.0"`, `method` is always `"notifications/tools/list_changed"`, and `params` is an optional `NotificationParams`. It is delivered only on a `subscriptions/listen` stream where the client requested `toolsListChanged`. In this example, `params._meta` holds the subscription ID `listen-1`:

```json
{
  "jsonrpc": "2.0",
  "method": "notifications/tools/list_changed",
  "params": {
    "_meta": {
      "io.modelcontextprotocol/subscriptionId": "listen-1"
    }
  }
}
```